# Decision guide: setting a Claude Code default that others may or may not change

Claude Code settings differ in how much room they leave for an override. Pick the key that matches how firm your default needs to be.

**You want sessions to start with a particular role.** Set `agent` to the name of a built-in or custom agent, as in `{"agent": "code-reviewer"}`. The main thread then runs as that subagent, with its system prompt, tool restrictions and model, and sessions dispatched from `claude agents` default to it. The key is unset by default and works in user, project, local or managed settings. It is a soft default, since the `--agent` flag takes precedence for a single session.

**You want everyone in the organization to have a remote MCP (Model Context Protocol) server.** Use `managedMcpServers` in managed settings, with Claude Code v2.1.259 or later. Users can switch a provided server off, but editing and removing it are closed to them. Their own servers stay in place.

**You want prompts back for servers in a project's `.mcp.json`.** Setting `enableAllProjectMcpServers` to `false` works only under conditions. In a trusted folder, it overrides a `true` that sits in a lower-precedence file. In a folder whose trust dialog hasn't been accepted, a `true` in any file that Claude Code honors is sufficient to approve all project servers. The prompts apply to interactive terminal sessions, and some other sessions connect a pending server without asking.

**You want one project server kept out regardless of approvals.** Name it in `disabledMcpjsonServers`. That rejection beats both `enableAllProjectMcpServers` and the per-server approval list `enabledMcpjsonServers`.